For years a real-estate listing generator has tracked its agencies with a tenant column in its own database. All agencies share one Claude workspace, so from Anthropic's side the internal column says nothing about whose request is whose.

When the vendor offers Enterprise Frontier Safeguards (EFS) to those agencies, a beta capability that stores safety data in a bucket held by the vendor or the customer, the platform's answer is the user profile. A user profile is an API record that lets Anthropic distinguish one customer's or application's requests from the vendor's own and from other customers'. One EFS workspace can carry traffic for many customers, which is why each request carries the ID of a user profile. The vendor includes the matching profile ID with every request that it sends for an agency.